The connectivity check for a Claude Tag Google Cloud identity connection has Claude request a bucket's metadata from Cloud Storage, with your own bucket name substituted for `example-reports`:

```bash
curl -sS -o /tmp/resp.txt -w '%{http_code}' https://storage.googleapis.com/storage/v1/b/example-reports
```

The check passes when the status is 200 and the JSON body in `/tmp/resp.txt` has a `kind` of `storage#bucket`. That result confirms two steps at once: the exchange of Claude's short-lived identity token at the workload identity pool, and the API call made with the resulting Google credential.